**Q: I'm writing a runbook for enabling Enterprise Frontier Safeguards on linked workspaces that already exist. What order do the steps go in, and what access is needed?**

First confirm that the linked workspace (one tied to a single customer's user profile) is not on Legacy zero data retention, because EFS can't be turned on there. Then use the Claude Admin API with a credential that can attach storage:

1. Check what turning on EFS changes. For a workspace that carries traffic, also check when and where Access Transparency turns on.
2. Attach the customer's bucket, turning off Anthropic Human Review in that same request.
3. Attach the customer's key if they use one, in that request or a later one.

For a customer with a key, send nothing through the workspace until step 3 is done.